**What controls page fetching with your organization's model provider**

Which pages Claude can reach in Cowork depends on the admin's setup when Claude Desktop is deployed with an organization's own model provider. The standard web fetch prompt rules are set aside there. If the admin has set up a connector to fetch pages for Claude, the connector makes the decision and the host list does not. Without such a connector, the deciding control is the admin's list of allowed hosts.